# Worked example: what Priya finds in her Claude data export

Priya has a Claude Pro plan, one of the four plans (Free, Pro, Max, and Ultra) that offer the monthly recap, a summary of her topics and usage patterns shown on the Reflect page in Settings. She has opened the recap several times, mostly in Claude for Android.

This week she did two things. She deleted a chat about a trip she had canceled, which one of her recaps had used. Then she turned off **Generate memory from chats** in **Settings > Your Claude**, which disables the recap and hides the stored ones. Now she wants to reread what the recaps said.

She signs in on the web to export her data. Claude Desktop would also have worked.

**Recaps hidden by the memory setting.** These are in her export. Switching memory off didn't delete them, and the export includes saved recaps even when the Reflect page doesn't show them.

**The recap that used the trip chat.** Priya shouldn't count on finding this one. When a chat, session, or task behind a recap is deleted, the app hides that recap and the export excludes it. She might still see it, because in some cases such a recap remains stored for longer and can turn up in an export until it is removed.

**Her time in the app.** The time Priya has Claude open is still recorded with the recap turned off. That record isn't part of data exports, so she won't find it in hers.